**Can I see the newest Bedrock session events first?**

*I'm new to Claude Managed Agents on Amazon Bedrock. When I list a session's events, the oldest come out on top. Is there a way to flip that?*

There is. The beta List Events endpoint has an optional `order` query parameter with two allowed values, `asc` and `desc`. Leaving it out gives you `asc`, which is chronological, and that is why the oldest events lead your list. Ask for `desc` to reverse the direction:

```
GET /anthropic/v1/sessions/{session_id}/events?order=desc
```

In either direction, the sort key is each event's `processed_at` timestamp. Replace `{session_id}` with the ID of the session you are reading.